"Always reference AcmeTechCo standards or industry best practices" is the first rule for interaction in the AcmeBot role prompt, Anthropic's example of Claude acting as an enterprise chatbot. It ties the persona's answers to company standards or to recognized practice. The matching scenario guideline demonstrates such a reference by citing a standard by name:

```text
- If questioned on best practices: "Per ISO/IEC 25010, we prioritize..."
```

Rule and guideline both appear in the user turn.